**Creating, reading, changing and listing agents in Go (beta)**

An agent is represented in Anthropic's Go SDK by the beta type `anthropic.BetaManagedAgentsAgent`. At /v1/agents, POST creates one and GET lists them in a `pagination.PageCursor` page. At /v1/agents/{agent_id}, GET reads one and POST changes it. The param types are named `BetaAgent...Params`, which differs from the response type's name. All four operations belong to `client.Beta.Agents`.

```go
client.Beta.Agents.New(ctx context.Context, params anthropic.BetaAgentNewParams) (*anthropic.BetaManagedAgentsAgent, error)
client.Beta.Agents.Get(ctx context.Context, agentID string, params anthropic.BetaAgentGetParams) (*anthropic.BetaManagedAgentsAgent, error)
client.Beta.Agents.Update(ctx context.Context, agentID string, params anthropic.BetaAgentUpdateParams) (*anthropic.BetaManagedAgentsAgent, error)
client.Beta.Agents.List(ctx context.Context, params anthropic.BetaAgentListParams) (*pagination.PageCursor[anthropic.BetaManagedAgentsAgent], error)
```